**Owner email alerts for Admin API writes to Claude Desktop**

Email alerts go to Owners when an Admin API write to the Claude Desktop configuration changes where users' apps connect or sign in, what can run on their devices, or the `status` field (`active` or `disabled`). Each alert identifies the key that made the write by its ID, which has the form `apikey_…`. Users' apps pick up an API-written change just as they pick up one saved in the Enterprise Admin Console.